If 1,000 output tokens from a Claude 4.6 or later model consume 1,100 tokens of Priority Tier capacity, the cause is a 1.1 burndown rate, meaning the capacity deducted per token. Input tokens get the same multiplier. The Claude API applies it to match the 1.1x price of US-only inference on those models, which a request selects with `inference_geo: "us"`. Priority Tier is a legacy service tier that only organizations with an existing capacity commitment can use.